**Which running programs Claude is told to leave alone**

A program that the user launched, and that Claude did not start, is one Claude is told not to stop unless the user asks for it. Programs that Claude started are the only ones it is told it may stop on its own. This instruction belongs to Claude Code's auto mode, and it was introduced on December 9, 2026, in version 2.1.341.